Findings and a recommendation need to share one summary slide, each under its own heading, for an equity research associate's morning deck. The content slide example in the SKILL.md template of the ppt-template-creator skill, from Anthropic's anthropics/financial-services repository, covers that layout. It recognizes the title by placeholder type (`ph_type == 1`) and the body by placeholder `idx`, then mixes two level-0 headers with level-1 bullets in a single text frame. The wording is sample text only, and the bracketed values come from analyzing the template.

```python
slide = prs.slides.add_slide(prs.slide_layouts[[CONTENT_IDX]])
for shape in slide.shapes:
    if hasattr(shape, 'placeholder_format'):
        ph_type = shape.placeholder_format.type
        idx = shape.placeholder_format.idx
        if ph_type == 1:
            shape.text = "Executive Summary"
        elif idx == [BODY_IDX]:
            tf = shape.text_frame
            for para in tf.paragraphs:
                para.clear()
            content = [
                ("Key Findings", 0),
                ("Revenue grew 40% YoY to $50M", 1),
                ("Expanded to 3 new markets", 1),
                ("Recommendation", 0),
                ("Proceed with strategic initiative", 1),
            ]
            tf.paragraphs[0].text = content[0][0]
            tf.paragraphs[0].level = content[0][1]
            for text, level in content[1:]:
                p = tf.add_paragraph()
                p.text = text
                p.level = level
```